A chief financial officer at a logistics firm worries that an AI system working on his books would answer from general knowledge and ignore how his company actually records things. Rillet, an agentic ERP (enterprise resource planning system) on Claude Marketplace, addresses this concern through a direct connection. Claude connects directly to Rillet, and that link gives AI agents the context and tools to reason, execute multi-step accounting workflows and take action. Rillet's listing says that every answer and action is grounded in four things belonging to the company: its live ledger, its transactions, its contracts and its accounting policies. The listing also says that humans retain control. For the CFO, this means that, by Rillet's account, the agents draw on his firm's current records and rules while his team stays in charge.